How can a purchase fall apart after both sides have already signed a preliminary agreement? A finance instructor preparing a class on acquisitions wants a compact, clearly invented example of that failure.

One appears in the Brightline Motion seed memory of Deal Desk, the Claude Managed Agents workshop in Anthropic's anthropics/cwc-workshops repository, where all companies and financials are fictitious. In the entry, dated 2025, Brightline Motion was a robotics integrator with $61M in revenue. The letter of intent (LOI) was signed at 10.1x, and the acquirer walked at the confirmatory stage that followed. Integration of the ERP (enterprise resource planning) and MES (manufacturing execution) systems had been scoped at 6 months, but vendor quotes came back at 14-18 months. With that delay the synergy case evaporated, and the abandoned transaction left a $1.8M dead-deal cost.